A freelance designer has tried AI tools that write code for her clients' sites, and her main complaint is the repair cycle. The code comes back broken, she asks for a fix, the fix breaks something else, and she asks again. She wonders whether any company has measured a drop in that back-and-forth.

One company has reported a figure. According to Anthropic's case study of Lazy AI, a platform where users build web apps through conversational prompts, Lazy AI reduced code generation that requires multiple rounds of fixes by 51% with Claude. The model that Lazy AI integrated was Claude 3.5 Sonnet. The case study says the reduction streamlined development workflows and improved efficiency. The number describes Lazy AI's own platform and concerns exactly the kind of output the designer dislikes: generated code that needs fixing more than once.